**Self-hosted runner: `--trust-workspace false`**

`--trust-workspace false`, an option of the Claude Code self-hosted runner, received a breaking change in version 2.1.339 (December 7, 2026). Preparation belongs before the update. Put these four things that sessions need into the host's `settings.json`:

- allow rules
- folders, written as full paths
- sandbox hosts
- the model